**I freelance and my invoices are just one long list. Can Claude make sense of it?**

Yes. Upload the list to Claude and it can rebuild it as a tidy spreadsheet with a financial dashboard designed around your business. A file with four columns is a workable starting point: the date, the client's name, what the project was, and the amount you billed. From those records Claude can produce a total income figure, a month-by-month breakdown, and a ranking of clients with the biggest payers at the top. The dashboard isn't limited to those three views, since Claude tailors the spreadsheet to your situation. If other numbers matter more in your line of work, say so in the same message.